**Reading reasoning, prose and tool requests from a Claude response**

One Claude Messages API response can mix reasoning, ordinary prose and tool requests, and the Anthropic Python SDK puts each kind under different attributes. Reasoning is in `block.thinking`, with its signature in `block.signature`. Prose is in `block.text`. For a tool request, the tool is `block.name`, the arguments are `block.input` and the identifier is `block.id`. Choosing the right attribute means checking the kind of block first:

```python
for i, block in enumerate(response.content):
    print(f"Block {i + 1}: Type = {block.type}")
```

The matching values of `block.type` are `thinking`, `text` and `tool_use`.